Late on a Friday, a Claude Enterprise administrator at an architecture firm needs to undo a single Plugin installation setting. Writing a program for one change seems excessive, and she has a terminal open.

One curl command against the Plugins API's Remove Plugin Installation Setting endpoint is enough:

```bash
curl https://api.anthropic.com/v1/organizations/plugins/$PLUGIN_ID/installation_settings/$TARGET \
    -X DELETE \
    -H 'anthropic-version: 2026-10-21' \
    -H "Authorization: Bearer $ANTHROPIC_API_KEY"
```

She sets `PLUGIN_ID` to the ID of the organization-owned Plugin, which starts with `plugin_`. `TARGET` is `organization` for the organization-wide setting or an RBAC Group's `rbac_group_` ID for one group's setting. `ANTHROPIC_API_KEY` must hold an Admin API key with the `write:plugins` scope. The `anthropic-version` header is needed because the command sends no `anthropic-beta` header. A successful reply has the type `plugin_installation_setting_deleted`.